Anthropic's finance plugin appears in the company's guide "The AI investment firm" as a starting point for three kinds of work in a fund's month-end close: journal entries, reconciliations, and variance analysis. The guide mentions it as part of a workflow in which the finance team saves its month-end checklist as a skill and Claude prepares the close for the team to review.